Binder Gauntlet, Anthropic's Claude Code skill for designing and checking de novo miniprotein binders, installs with two commands typed inside Claude Code. The first adds the life sciences marketplace and the second installs the skill from it:

```
/plugin marketplace add anthropics/life-sciences
/plugin install binder-gauntlet@life-sciences
```

Installation alone is not enough for a run. Claude Code has to be on a machine with a GPU, and the open-source design tools have to be installed already.